**Decision guide: which check fits the work you did with Claude**

Rereading Claude's output for obvious errors is one way to check it, but it was the minority practice among the 129 Claude Academy participants interviewed for Anthropic's Education Report "How people check Claude's work," especially on technical tasks. The most commonly reported practice, described by 51% of participants, was verification against something outside the conversation: source documents, official docs, the person's own data, another person, or another AI. Of the checkers, 10% combined several independent checks. These figures describe a sample of mostly daily users and not Claude users in general.

What counted as an external source of truth varied with the task:

| If the work is | Participants leaned on |
|---|---|
| Code | Tests, in most cases |
| Research or analysis | Cross-checks against sources and second opinions |
| Writing | Domain knowledge and a peer's careful read for fit |

For nuanced knowledge work, a second AI is also an option. Ten accounts in the study described having one AI check the work of another on such tasks.

**If you are not a software developer,** you probably have no tests for your work, but the report says the idea transfers to any field and recommends building tests for the work products you create most often. A content writer can write rubrics covering voice, tone, and format. A lawyer can define policies and rules against which generated contract language is checked.

**If you want to reuse or share the check,** iterate with Claude to turn your validation test into a reusable skill, which colleagues can then use as well.